Lena is turning a colleague's one-off shell command into a shared HTTP helper for her school district's tutoring agent. The command fetches one past entry from the agent's saved notes, and she wants to know which Anthropic-specific headers the helper should let callers pass.

The beta Retrieve a Memory Version endpoint of the Claude API on Amazon Bedrock, which returns one recorded change to a memory, accepts two such headers. Both are optional:

- `anthropic-version` is a string.
- `anthropic-beta` is an array of `AnthropicBeta` values.

Anthropic's curl example for this endpoint sends both of them:

```bash
-H 'anthropic-version: 2026-10-21' \
-H 'anthropic-beta: managed-agents-2026-04-01'
```

Lena can give her helper one string option for the version and one list option for the beta values, and start from the two values in that example.